The Machine is a plugin listed in the Claude marketplace on claude.com. Its maker carries the same name, The Machine, and the listing is marked "Anthropic verified". The plugin's job is to connect Claude to the user's own Machine, and it includes skills that say when and how to use that Machine.